Every morning Lucía, an event planner on a Mac, copies text from local files and message threads and pastes it into Claude. She wishes Claude could reach those things itself.

Desktop extensions in Claude Desktop do that. They are installable packages, similar to browser extensions, and each one is a local MCP server for Claude Desktop. With one click they connect Claude to local files, calendars, emails, and messaging apps. A curated directory of verified extensions is available inside the app, with options such as filesystem access and iMessage, which match Lucía's two chores. Extensions use code signing, encrypted storage for sensitive data like API keys, and enterprise policy controls.

To browse them, Lucía opens Settings > Desktop app and selects "Manage" next to Extensions. In the older Settings layout, the path is Settings > Extensions.